Kwame, who maintains integrations for a hotel group, sees a refused agent in the log and wants to grant it access. The logged reason looks harmless, so he is about to paste the identifier into his config.

He must check its prefix first. With the Claude Tag gateway sample (anthropics/claude-tag-wif-gateway-sample), a logged subject should be pinned only if it starts with the organization's Subject prefix, whatever rejection reason was logged. The prefix is shown in the **Connect a gateway** dialog and has this form:

```
wimse://identity.anthropic.com/org/<YOUR_ORG_ID>/agent/
```

A reason such as `unmapped_subject` or `organization_not_in_config` only compares the subject with the config, so it does not replace that check. The log can also show agents of other organizations. Kwame compares the subject with the prefix in the dialog and adds it under `principals` in `config.yaml` only if it matches.